**CA capacity of an MCP tunnel in Claude Enterprise**

An MCP tunnel in Claude Enterprise holds a maximum of two certificate authorities (CAs). That capacity belongs to the tunnel as a whole, no matter how many clusters or hosts serve it. An install, meaning one deployment of the tunnel stack on a cluster or host, takes up one of the two places when it has a setup token. An added Docker Compose host works differently: it doesn't run setup, and it uses the server certificate and CA of the first host.